Nine models are listed for the `output-300k-2026-03-24` beta header, which supports up to 300k output tokens on the Message Batches API. Five are Opus models: Claude Opus 4.6, Claude Opus 4.7, Claude Opus 4.8, Claude Opus 5 and Claude Opus 5.5. Three are Sonnet models: Claude Sonnet 4.6, Claude Sonnet 5 and Claude Sonnet 5.5. The only Haiku entry is Claude Haiku 5.5. The higher limit is a beta and concerns batches, not the synchronous Messages API.